**I use a screen reader and terminal apps can be hard to follow. Does Claude Code do anything for that?**

Yes. Claude Code has a screen reader mode for its CLI (command-line interface). The mode renders the interface as plain text, so someone using a screen reader can follow what Claude is doing without a terminal layout getting in the way.

Screen reader mode is opt-in, which means you have to turn it on yourself. One way is to start Claude Code with a flag:

```
claude --ax-screen-reader
```

An environment variable (`CLAUDE_AX_SCREEN_READER=1`) or a setting (`"axScreenReader": true`) enables the same plain-text rendering.